**Q: I've run design campaigns with physics-based filters for years. What does the binder-gauntlet skill claim that structure-prediction confidence filtering buys me, and where does the benefit stop?**

Anthropic's binder-gauntlet skill, used to design and check de novo miniprotein binders, attributes its claim to published calibration. The caveat in `references/honest-limits.md` reads: "Published calibration says confidence filters of this kind raise wet-lab hit rates (roughly an order of magnitude over physics-only filtering) and do not predict affinity or rank binders by strength." The benefit is in hit rate, at roughly an order of magnitude compared with physics-only filtering. It stops there. According to that calibration, the confidence filters do not tell you how tightly a design binds, and they do not order your binders from strongest to weakest.